**Q: New to Claude Code. When the sandbox asks me for permission in fullscreen mode, do I have to use the keyboard, or can I use my mouse?**

Either works. Claude Code 2.1.354 (December 21, 2026) improved sandbox permission prompts in fullscreen mode so that you can click a choice to answer. Pressing the choice's keys still works too, since clicking was added alongside the keyboard and didn't replace it. The improvement was made for fullscreen mode. If clicking a choice does nothing, confirm that you're in fullscreen and run `claude --version` to check that your version is 2.1.354 or later.